**People keep telling me my prompts to Claude should be "clear." What does that mean concretely? I think I'm already clear!**

For a prompt to Claude, "clear" comes down to three things you can check:

- The language is simple enough that anyone can understand it.
- The prompt states exactly what you want, without beating around the bush.
- It leads with a straightforward statement of Claude's task.

Read your first line against that list. If it opens with a roundabout description, such as "I need to know about those things people put on their roofs that use sun," it fails the second and third checks. "Write three paragraphs about how solar panels work" passes all three.